**I left `networking` out of my Managed Agents environment request, figuring it would be locked down like in the Console. Is it?**

No. The API and the Claude Console start from opposite positions. In the Claude Managed Agents beta, an environment create request with no `networking` field ends up with `unrestricted` networking, meaning full outbound access except for a general safety blocklist. The Console's form for creating an environment opens with **Limited** selected and nothing else allowed.

Always state `networking` explicitly in API requests, as in this Python SDK example:

```python
environment = client.beta.environments.create(
    name="python-dev",
    config={
        "type": "cloud",
        "networking": {"type": "limited", "allow_package_managers": True},
    },
)
```